**Questions and answers about Claude Data**

**Is Claude Data the same product as Claude Dashboards?**
Yes. Claude Dashboards launched in beta in October, and Anthropic renamed it Claude Data when it reached general availability on November 10, 2026. Anthropic said it changed the name because the way companies use their data is broader than dashboards.

**What data can a team ask about?**
The Dashboards beta let teams put quick questions to their company's data in tools like Amazon Redshift, BigQuery, and ClickHouse. Claude Data needs a data connector, such as a warehouse or CRM.

**How does a team avoid dashboards that disagree with one another?**
The company's data team can certify the queries that everyone should use, creating certified definitions of metrics. These certified queries are meant to stop people from building or working on dashboards with conflicting data.

**How can a reader recognize such a chart?**
Charts built on certified metrics carry a "certified" badge.

**Can a colleague without connector access see current numbers?**
With live sharing, yes. A colleague who opens a shared dashboard sees up-to-date numbers even without access to the connectors that keep the data current.

**Can that colleague query the data freely through the sharer's access?**
No. Viewers see the results of the queries the sharer has approved, and running other queries with the sharer's access is not possible.

**Are these two features generally available?**
At the November 10, 2026 launch, Claude Data itself was generally available, while certified queries and live sharing were both in beta.